Cache writes in Claude prompt caching, the charge for creating an entry, are priced by time to live (TTL). A write costs 1.25× the base input price with the 5-minute TTL and 2× with the 1-hour TTL. The longer TTL keeps entries alive across gaps in bursty traffic. Its more expensive write means that more reads are needed before it pays off.